**Memo to procurement: sequencing a discounted rollout of Claude Platform on AWS**

Engineering wants to start sending requests to Claude Platform on AWS, and we expect a negotiated discount. The discount depends on the order of events, because usage that occurs before the private offer is accepted can never be discounted afterward.

**Before sign-up.** Private offer terms come from our Anthropic account representative. If we already have an Amazon Bedrock private offer, we should raise it with our Anthropic or AWS account representative before getting started, so that our discounts are applied correctly on Claude Platform on AWS.

**At sign-up.** Sign-up happens on the **Claude Platform on AWS** service page in the AWS Console. The console looks up any private offer tied to the account and prompts for acceptance in AWS Marketplace. Engineering should hold traffic until that acceptance is complete.

**Once traffic starts.** Usage is metered to AWS Marketplace hourly in Claude Consumption Units (CCUs), the unit used for marketplace invoicing. Do not look for the discount in the unit price, which is fixed at $0.01 USD per CCU. The discount is taken when token usage is converted to CCUs, so it reduces the number of units metered.

**At month end.** Invoices are monthly and postpaid. The platform has no prepaid credits, so there is nothing to purchase in advance. Metered CCUs exclude tax, which AWS Marketplace handles. Claude in Microsoft Foundry follows the same rules for discounts, arrears payment and pre-tax metering, with Azure Marketplace handling tax there.